"Never recorded" is the caption a property-management firm's developer has drafted for empty turns in its Cowork history page. The caption claims too much. In Compliance API local session transcripts (Claude Enterprise, sessions on users' machines), a message with `provenance.type` `content_unavailable` and reason `not_captured` has no content available, but that does not prove nothing was stored. Content that Anthropic's data-handling policies withhold from the Compliance API reports the same reason, as do individual turns withheld within an otherwise captured session. "Content not available" is accurate wording.

There is one exception: an unusable customer-managed encryption key makes the request return 503 Service Unavailable. For that reason `cmek_key_revoked`, which is reserved for content encrypted under a key that is unavailable (for example, revoked), is not currently returned. The page should still handle it for forward compatibility.